On his first day with the MCP Inspector's TUI client, the terminal interface for exploring Model Context Protocol servers, Owen presses `p` expecting to see prompts and lands in a message history instead. Then `c` fails to open the console.

The TUI's tab keys are chosen to avoid collisions, so they are not always the first letter. Protocol holds `p`, so Pro**m**pts takes `m`. `c` is the global Connect action, so C**o**nsole takes `o`.

| Tab | Key | Tab | Key |
| - | - | - | - |
| Info | `i` | Tools | `t` |
| Auth | `a` | Tasks | `s` |
| Resources | `r` | Events | `e` |
| Subscriptions | `u` | Protocol | `p` |
| Prompts | `m` | Network | `n` |
| Skills | `k` | Console | `o` |

Tasks takes `s`, its only free letter, which pushes Subscriptions to `u` and Skills to `k`. Note that `s` does not switch tabs while the Auth pane is focused, nor does `e` while the Info pane is.